**An MCP test server with prompts, resources and tools**

A developer working with the Model Context Protocol (MCP) may want a single server that offers prompts, resources and tools together, to test against or to use as a reference. The official reference server built for that role is named Everything. On GitHub, `modelcontextprotocol/servers` holds it under `src/everything`, next to the other current reference servers such as Fetch and Time.